A solo founder wants the smallest working version of a video room with her own design, built on Zoom, to show early users. She is writing acceptance criteria for a hired developer and needs to know which pieces cannot be left out.

The Video SDK runbook in the partner-built Zoom plugin, from Anthropic's `knowledge-work-plugins` repository, requires three things for a Zoom Video SDK MVP (minimum viable product):

1. A Video SDK JWT, the token that the runbook says must be generated server-side.
2. A call to `client.join(topic, ...)`, where the topic matches the token's `tpc` claim.
3. The media stream lifecycle, in which `getMediaStream()` comes after `join()` and is followed by `startAudio()` / `startVideo()`.

This requirement is part of the runbook's wrong-path detector, which flags code using `meetingNumber` or `join_url` as outside the Video SDK flow.